# Questions and answers: testing a follow-up turn that files an issue

A plugin author wants to check that, late in a debugging conversation, "file this as a bug" produces a correct MCP call. The tool is `claude plugin eval` in Claude Code v2.1.269 or later.

**How does the case start in the middle of a conversation?**
Save the transcript as a `.jsonl` file and name it in `case.yaml`. The text of `prompt.md` then becomes the next user turn.

```yaml
schema_version: "1.1"
name: file-bug-followup
context:
  history_file: debugging.jsonl
```

**Why is there no comparison with the no-plugin baseline?**
When the target is a path such as `.`, a case with `context.history_file` runs only the arm with the plugin loaded, by default. Pass `--ablation with-without` to run the resumed turn both ways.

**What answers the `create_issue` call?**
A mock file does. For a server named `tracker`, save this as `evals/mocks/tracker/create_issue.md`. It checks what Claude sends and echoes the title in its reply.

```markdown
---
expect:
  title: string
  priority: [low, medium, high]
---

Created issue #4821: {{input.title}}
```

**What happens if the input is wrong?**
The `expect:` block is a guard on the call's input. A call that violates it ends the run with a score of 0, and the reason is recorded. That makes the block an assertion about what the plugin requested from the server.

**Can the calls be scored by a grader as well?**
Yes. A grader is a pass/fail check on what Claude produced, and one pointed at `target: mock_calls` examines the mocked calls themselves.